A business intelligence developer counts distinct `user.id` values in Claude Code telemetry and calls the result "headcount." The total exceeds the number of engineers, many of whom have Claude Code on both a laptop and a workstation.

In Claude Code's OpenTelemetry data, `user.id` is normally an installation-scoped identifier. It identifies an installation rather than a person, so it is a poor basis for counting people across machines.

One exception applies. In sessions signed in to a Claude apps gateway through `/login`, `user.id` holds the IdP (identity provider) subject taken from the token that the gateway issued. If part of her fleet signs in that way, the same attribute means different things in different rows. For sessions signed in with a Claude account, events also include `user.account_uuid` and `user.email`, which describe the authenticated user rather than the installation.